**Q: Why are there two limits on subagents in the Claude API orchestration-mode example? I expected one cap.**

They control different things. In this example the model queues subtasks through a custom `Workflow` tool, and the code runs them as parallel subagents. `MAX_TOTAL_SUBTASKS` bounds how many prompts a single Workflow call accepts. `MAX_CONCURRENT`, set to 10 in the Python version, bounds how many are in flight at any moment. Keeping them separate lets the model plan a large backlog without launching all of it together.

Every accepted prompt passes through the journal, a local file of earlier results keyed by prompt hash, so finished work is reused. The PHP port differs: it runs subtasks sequentially and ignores `MAX_CONCURRENT`.